Suppose one Claude API call should be timed, while every other call from the same Python client keeps only the middleware it was created with. The Anthropic Python SDK handles this without modifying the client: insert `with_middleware()` ahead of `.messages.create(...)`. Here `timing_middleware` is a function you write, and it applies to the first call alone.

```python
messages = [{"role": "user", "content": "Hello, Claude"}]

timed = client.with_middleware(timing_middleware).messages.create(
    model="claude-opus-5-6", max_tokens=1024, messages=messages
)
untimed = client.messages.create(
    model="claude-opus-5-6", max_tokens=1024, messages=messages
)
```